**How to create a Console Admin API key**

A Console Admin API key lets a program manage a Claude Console organization on Claude Platform. Check the prerequisites first, since two of them affect what the finished key can do.

**Before you begin**

1. Confirm that you are working in an organization. An individual Console account can't create an Admin API key, so set up an organization if you have none.
2. Confirm that you hold the admin role in that organization.
3. Decide whether the key will read the Activity Feed, the Compliance API's record of organization-wide activity events. If it will, enable the Compliance API now. A key made before enablement can't read the feed, and the remedy is a replacement key.
4. Find out whether the Safety Cases API is available to your organization. Any key created while it is available can also read and respond to the organization's Safety Cases. There is no option to exclude that access, so restrict who creates keys and who holds them.

**Steps**

1. Sign in to the Claude Console and open the Admin keys page at `platform.claude.com/keys/admin-keys`. This page is separate from **API keys**, which lists Developer API keys, the ones for calling Claude that the Console names simply "API key".
2. Click **Create admin key**.
3. Give the key a name and select a key expiration.
4. Click **Add**.
5. Copy the secret, which begins with `sk-ant-admin01-`, and put it in your secrets manager. The Console displays the full value only this one time.